The probe-sdk skill, the Zoom Probe SDK reference in the partner-built Zoom plugin for Claude, declares nine trigger phrases in the frontmatter of its `SKILL.md`. Three of them name the SDK itself, and the other six describe diagnostic or preflight work.

```yaml
triggers:
  - "probe sdk"
  - "zoom probe"
  - "@zoom/probesdk"
  - "media diagnostics"
  - "network diagnostic"
  - "preflight check"
  - "diagnose audio video"
  - "browser compatibility diagnostics"
  - "diagnostic report"
```